**`BetaNoBillingWorkspaceRole`**

`BetaNoBillingWorkspaceRole` is a role type with four values in the Claude platform's beta Workspaces API. It matches `BetaWorkspaceRole`, the five-value type of Workspace roles, except that `"workspace_billing"` is absent. The admin, developer, restricted developer and user roles are the ones that remain.

```
BetaNoBillingWorkspaceRole = "workspace_admin" or "workspace_developer" or "workspace_restricted_developer" or "workspace_user"
```